A research group pays for its own cloud account and wants all of its Claude Code traffic to stay there, even during an outage. The administrator notices that the group's requests spill into the company-wide account whenever its own account fails.

In the Claude apps gateway, that spill comes from an upstream (an inference destination in `gateway.yaml`) that is open to everyone. Pinning a team to a single upstream takes two steps. First, give every upstream a `groups` list, the identity provider groups allowed to reach it. Second, confirm that no other upstream lists any group the team's developers belong to.

The arrangement has two costs. The pinned team has no failover, since no second upstream is open to it. Developers who belong to no listed group also lose access, and their requests fail with a `400`. `groups` requires Claude Code v2.1.314 or later on every gateway replica.